A mobile app agency has an agent that writes and repairs unit tests for client projects, and it needs to shave roughly a third off each attempt. One proposal gives the chores to small, cheap helper models.

Anthropic tested this on an internal coding benchmark on Claude Managed Agents. Claude Opus 5.5 at `medium` effort received Claude Haiku 5.5 subagents and a short delegation prompt. Cost per attempt fell 32%, and the pass rate fell about 4 percentage points (95% interval 1.3 to 7.1). A mix of `low` and `medium` effort without subagents would give about the same at that cost, which makes the helpers an alternative to lowering effort, not an improvement on it. The agency should compare Claude Haiku 5.5 subagents with lower effort on its own coding tasks first.